Thinking tokens are the tokens a Claude model generates when thinking is in use on the Claude API. They count toward the context window limit, form a subset of the `max_tokens` parameter, are billed as output tokens, and count toward rate limits. Under adaptive thinking, Claude determines its thinking allocation dynamically, which means the number of thinking tokens varies from one request to the next.